**I thought Claude for Financial Services was just the data connectors under another name. Does it include anything else?**

It includes more than that. Claude for Financial Services adds expanded services on top of the ability to connect to financial data tools. There are two additions:

- **Specialized Skills** for institutional-grade analysis and frameworks, such as those for financial analysis or valuation.
- **Expert implementation support**, delivered through tailored onboarding, training and best practices.

A team that drafts investment memos with Claude from connected data platforms would look at Claude for Financial Services when it wants those analysis Skills and implementation help in addition to the financial data connections.